A travel-itinerary generator ran on Opus 4.8 with plain requests holding just a model, a token limit and messages. Its developer points it at Claude Opus 5 and finds that the model now reasons before answering, though nobody asked it to.

The default changed between versions of the model on the Claude API. With Opus 4.8 and Opus 4.7, leaving out the `thinking` parameter meant no thinking. With Claude Opus 5, thinking is on by default, and a request without the parameter runs adaptive thinking, the mode that uses no fixed token budget. Omitting it and sending `thinking={"type": "adaptive"}` from the Python SDK are equivalent there. If the itinerary tool should skip reasoning on Claude Opus 5, it has to send `thinking={"type": "disabled"}`, which is accepted only at effort `high` or lower.